# Promptable and non-promptable offerings side by side under EFS

Two things follow from how an offering is classified when you provide Enterprise Frontier Safeguards (EFS) to your own customers ("end customers"): who you can serve with EFS, and how many user profiles you need. A user profile is identified by an ID that you send on each request. The classification, promptable or non-promptable, is made per offering.

| | Promptable | Non-promptable (on Claude Platform) |
|---|---|---|
| Who can be served with EFS | Eligible end customers only | All of the offering's end customers |
| Eligibility condition | Eligible when you first serve them | Needed only for those who store their own safety data and review their own Safety Cases |
| User profiles | A single one per end customer | One, marked as non-promptable, can cover the group |
| Exception | Two for an end customer that serves Claude to its own customers | A separate profile for each end customer who must be eligible |

Read down the first column and the pattern is individual treatment. Every end customer has to qualify, and every end customer has its own profile.

The second column treats end customers as a group by default and pulls out only one subset. End customers who keep their own safety data and review their own Safety Cases must be eligible, and they can't sit under the shared profile.

Sharing has a cost that the table doesn't show. When a shared user profile is restricted or banned, every end customer it covers is affected.

The second column describes Claude Platform. For a non-promptable offering on a cloud platform, your account team says which requirements apply.